`inline_agents`, in the subagents configuration of the Claude Managed Agents beta Agents API, is an optional field that controls whether an agent can define inline agents when it spawns session threads. An inline agent is defined at spawn time and is not saved. The field defaults to enabled. Disabling it brings a requirement: `predefined_agents`, the list of saved agents that can be spawned, must then name at least one agent.

```
inline_agents: optional BetaManagedAgentsMultiagentInlineAgentsParams or null
```